**Holding session history yourself**

Hosting only the sandboxes doesn't put session history in your hands. In that arrangement, called self-hosted sandboxes, Anthropic still runs the rest of Claude Managed Agents and keeps transcripts until you delete them, outside the coverage of legacy zero data retention (Legacy ZDR). Storing transcripts yourself goes with running the server, its database, and the sandboxes, although the conversation still travels to the inference provider in each model call. The deployment that works this way is self-hosted Claude Managed Agents.